**Why did an MCP server fail, and which tools does it offer?**

When an MCP server fails to connect in a Python Agent SDK session, the message explaining it is under `error`. Its version sits in `serverInfo` beside its name, the tools it provides (each with `name` and `annotations`) are under `tools`, the configuration scope is under `scope`, and an `McpServerStatusConfig` is under `config`. Any of these five keys may be missing, since they are the optional part of `McpServerStatus`.

```python
# response is the result of ClaudeSDKClient.get_mcp_status()
for server in response["mcpServers"]:
    if server["status"] == "failed":
        print(server["name"], server.get("error"))
    for tool in server.get("tools", []):
        print(tool["name"])
```